**`holdToasts` on a Claude Code mod's pane**

`holdToasts` is passed in a Claude Code mod's `$.ui.open` call, and it keeps toasts from appearing while that pane is showing. The pane may belong to the mod calling `$.ui.toast` or to a different mod. Closing the pane ends the hold. For a pane of your own that is meant to stay open, take `holdToasts` out of its `$.ui.open` call and reopen the pane.